Lawstronaut plans start at $15 per user per month, according to the plugin's listing in the Claude marketplace. The listing writes the figure as "$15 per user/month" and gives it as a starting price. Lawstronaut is a plugin that connects Claude to the Lawstronaut MCP, a Model Context Protocol server offering legal data such as legislation, regulations and case law.